Tomás leads a small team that builds a mobile game, and before he asks everyone to install a new tool he wants a plain list of what it can do with their GitLab projects. Code browsing alone would not be enough, since the team also plans releases, chases broken builds and keeps design notes there.

The marketplace listing of the GitLab plugin for Claude Code names five key capabilities. The plugin supports browsing and managing Git repositories, and it supports creating and reviewing merge requests. For builds, it covers viewing pipeline status and job logs. For planning, it covers managing project issues and milestones. It also supports working with project wikis. Tomás can match these to his needs: milestones for release planning, job logs for failed builds and the wiki for design notes.